# Hold versus idle: the two waits in an async tools loop

An application using async tools on the Claude Messages API pauses in two situations while slow calls (those answered with `"status": "running"`) are unfinished. Anthropic's Python loop treats them differently.

| | Hold | Idle wait |
| --- | --- | --- |
| Trigger | Every call in the response is `wait` | The response has no tool calls |
| Limit in the example | `MAX_WAIT_SECONDS = 600`, or a smaller integer `timeout_seconds` from a call | `MAX_IDLE_SECONDS = 1800` |
| Ends early | When the first running call finishes | When the first running call finishes |
| Nothing finished | Answer `wait` and send the next request | Exit the loop |

**The hold** depends on the wait tool, the only extra entry that async tools put in `tools`:

```json
{"type": "wait_20261101", "name": "wait", "max_wait_seconds": 600}
```

The API passes that number on to Claude, and your code enforces it. The slow tool itself, such as `run_tests`, has just `name`, `description` and `input_schema`, and its description may say "A run takes minutes."

A hold always ends in a short answer to the `wait` call: "A result arrived.", "No news. The wait ended after N seconds." or "No call is running." Tool output never goes there. It gets its own `tool_result` with the slow call's `tool_use_id`, later in the same `user` message, behind the results for the current response's calls.

A response that pairs `wait` with another tool triggers no hold. The loop collects finished calls with a timeout of 0 and answers everything immediately.

**The idle wait** has no call to answer. Late results simply go out as a `user` message. Because an empty-handed idle wait ends the program, choose a limit longer than your slowest tool takes.